A team may want any member of a Slack channel to hand Claude a problem without first configuring anything. That arrangement depends on Claude holding its own accounts to the team's tools, and an organization Owner is the person who grants them. With those accounts in place, Claude can act as soon as someone tags it in. The product that puts Claude to work in a team's Slack channels this way is Claude Tag.